**Q: After Claude writes a Word file with Anthropic's docx skill, how is it supposed to check that the thing looks right?**

The skill tells Claude to render the document and look at it:

```bash
zip -d output.docx '*/' >/dev/null || true
python scripts/office/soffice.py --headless --convert-to pdf output.docx
pdftoppm -jpeg -r 100 output.pdf page
ls page-*.jpg
```

The first line drops the ZIP's folder entries, because Word has refused a file containing them when it was opened through a cloud co-editing service. Next comes conversion to PDF, then to JPEG images that Claude reads. `pdftoppm` zero-pads page numbers to the width of the page count, so a twelve-page document gives `page-01.jpg` through `page-12.jpg`. The script path is relative to the skill's directory.